A product manager for a spreadsheet-cleanup agent asks for a forecast: how much faster will tasks finish once the prompt says speed matters and shows a running clock? The developer has found the effect that Anthropic measured for this technique on Claude Platform and is tempted to paste those figures into the plan.

Whether they apply depends on where the clock goes. The measured effect of telling the model that time matters and showing it elapsed time belongs to the placement that was measured. A clock can be sent as a new message or put at the end of the newest user message, and when an application's placement differs from the measured one, the figures don't carry over.

The developer should compare the agent's placement with the measured one. If they differ, the forecast should come from timing the team's own tasks and running its eval.